Two runs on the same contract may yield summaries of different lengths, and different contracts vary as well, so Anthropic's legal summarization estimates for Claude Opus 5.5 and Claude Haiku 5.5 may not match your bill. A small trial gives a figure based on your own material. Send a few of your documents through the Claude API, price each response using its token counts and the rates of the model you chose, average the results, and multiply by your total document count.